Cite check is an artifact, meaning an interactive tool used in Claude, in the Claude for Legal gallery. It compares a legal document with its sources and flags three kinds of problem: quotes that don't match, wrong page numbers, and sources that don't support the claim. Jurisdiction survey matrix, another artifact in the same gallery, compares one legal topic across states or countries in a single table and links to the underlying law. Data breach notice rules are one example of such a topic.